A regulatory affairs specialist compares the long and short versions of a trial forecast chapter and finds that a table has lost rows and a second table has disappeared. She asks what gets deleted.

The third cutting step in the condense_part prompt of the Clinical Trial Forecast skill (Anthropic's repository anthropics/life-sciences) gives Claude the list:

- Restatements of anything said earlier or in another part.
- Background a specialist knows, throat-clearing and meta-commentary.
- Duplicated tables, keeping the most complete one.
- Table rows that carry no weight.
- Captions longer than one sentence.
- Any figure whose takeaway is already in another figure.

Dropped rows leave a trace. Claude is told to keep the load-bearing rows, those that carry weight in the forecast, and to say "n further trials, listed in the parameter page" if it drops rows.